Claude Opus 5, whose model ID is `claude-opus-5`, was added to Claude Code in version 2.1.219, released on July 24, 2026. That release made it the default Opus model in Claude Code. Claude Opus 5 arrived with a 1M context window, and its fast mode was priced at $10/$50 per Mtok, where Mtok stands for one million tokens.